Halfway through a memory reorganization, a product manager at a recipe startup realizes the wrong conversations were selected, and her developer stops the job. Afterward they notice a partly written store still exists and the token counts keep shifting.

Both are expected in the Claude API's Dreams API (beta, header `dreaming-2026-04-21`), where such a job is called a dream. A `status` of `canceled` means a cancel request stopped the dream before it reached `completed` or `failed`. Cancelling does not erase output: if `outputs` references a memory store, that store keeps what the dream wrote. With `output_behavior` set to `update_existing`, the store in question is the input store itself; under the default `create_new` it is a new one. The `usage` counts can keep changing after the cancel, even though the `canceled` status itself is final.